**Q: Am I right that capitalization doesn't matter for key names in the Claude API beta computer toolset, so "escape" works like "Escape"? And which names are recognized?**

You're right. In the `key` action, which presses a key or key-combination on the keyboard, key names are case-insensitive. The Claude API beta Messages reference lists these common names as supported: "Return", "Tab", "Escape", "Up", "Down", "Left", "Right", "Home", "End", "Page_Up", "Page_Down", "Delete" and "BackSpace". The two paging keys are spelled with an underscore. The name goes in the `text` field of `BetaComputerKeyInput`, either alone or combined with modifiers using "+", as in "alt+Tab".